**Overheard at a pairing session: caching and message threads**

*Ines had just switched a coding agent to message threads, the Claude Messages API beta (header `message-threads-2026-08-12`) in which the server keeps the conversation between turns.*

**Ines:** The server has the history now, so caching comes with it, right?

**Tom:** No. The thread caches nothing for you, and you still choose the breakpoints. The simple route is `cache_control={"type": "ephemeral"}` at the top level of every request. The API puts it on the last cacheable block of that request's `messages`, so a turn reads the older conversation from the cache and writes itself in. It's a fixed field, so never vary the value, and nothing is cached below the minimum cacheable length.

**Ines:** I also marked `system` and `tools` on the create request. Are those lost once I stop sending them?

**Tom:** They stay in effect for all later turns, and so does a breakpoint on a message block before the last one. One on the last block writes the cache on that request, which is why each new turn needs a breakpoint of its own. Without one, a request might still read part of the conversation from the cache.

**Ines:** How many can I add per turn?

**Tom:** A request with `thread` allows 4 at most. Your `system` and `tools` breakpoints are counted again on each continue request, which makes two, and the top-level one makes three. Breakpoints on earlier stored messages aren't counted. You have room for one more block.

**Ines:** And a fifth?

**Tom:** That returns a 400 error with the code `thread_unsupported_request`.